# Code review: a Compose file for Claude Code self-hosted runners, proposed for production

This change targets a Claude Code self-hosted environment, a public beta feature on Team and Enterprise plans. It takes the Docker Compose recipe and gives the `post-session` lifecycle hook a longer timeout.

```yaml
services:
  claude-runner:
    image: <your-registry>/claude-runner:latest
    command:
      - self-hosted-runner
      - --environment-secret-file
      - /run/secrets/environment-secret
      - --capacity
      - "4"
      - --base-dir
      - /workspace
      - --post-session-hook-timeout-sec
      - "120"
    secrets:
      - environment-secret
    restart: always
    stop_grace_period: 90s

secrets:
  environment-secret:
    file: ./environment-secret
```

**Matches the recipe.** The `claude-runner` service, image, capacity, base directory and `environment-secret` wiring are unchanged. Only the last two `command` entries are new.

**Blocking: `restart: always` in production.** The policy handles crashes and also the normal exit after a drain, the runner's graceful shutdown. However, Docker restarts the same container and keeps its writable layer, so each restart lands on a used filesystem where hardening recommends a fresh one. The recipe is intended for evaluation. Recreate the container per run, or adopt an orchestrator that does.

**Blocking: `stop_grace_period: 90s`.** This is how long Docker waits after `SIGTERM` before killing the runner, and 90 seconds was sized for default settings. Since a shutdown setting changed, start one runner with these flags and read the number in its `This runner needs up to` startup line. Use at least that value. The number already includes any `--drain-wait-sec` wait, so if that flag is added later, read the line again and don't add the wait on top.

**Not an issue: restart loops.** If the runner can't start, Docker waits longer before each successive restart of the exiting container, up to a ceiling, so it won't retry in a tight loop.